**Empty output and zero values in Claude for Manufacturing**

Claude for Manufacturing's shared file `absent-is-not-zero.md` warns that "an empty section reads as good news." A missing "open maintenance work orders" line is taken to mean "no open maintenance," not "we could not see it," so skills in the Anthropic plugin must say which one applies every time. The file adds that zero and absent are different facts that most systems conflate, and that skills should decide which is plausible.